**Questions before swapping a dated model ID for its alias**

A team plans to change the model string in its Messages API calls from `claude-opus-4-5-20251101` to `claude-opus-4-5`. Claude Platform's Rate Limits API, an Admin API feature that reports organization and workspace limits, answers their capacity questions.

*Will the alias show up in the rate limit data at all?*
Yes. Each `model_group` entry has a `models` field naming every ID and alias that counts against the group. Dated IDs such as `claude-sonnet-4-5-20250929` are listed, and so are undated aliases such as `claude-sonnet-4-5`.

*How do we tell whether both strings count against the same group?*
Search the `models` lists for each one. A model string that you pass to the Messages API is found in exactly one `model_group` entry, so each search has a single answer. In an organization whose Claude Opus 4.x entry lists both strings, the swap stays inside that group.

*Can we reuse a partner company's lookup?*
Run your own. `models` covers only what an organization has access to, so two organizations can see different lists.

*Our workspace listing has no such group. Is the model unlimited there?*
No. By default the workspace list endpoint returns only overrides, meaning values stored for that workspace. A group that is absent has none and inherits the organization-level limit.

*Where do we read the inherited numbers?*
Repeat the workspace request with `include_inherited=true`, or query the organization endpoint. If the group is still absent with `include_inherited=true`, either it doesn't apply to the workspace or the organization has no limit set for it.